Hollis does the bookkeeping for a family print shop and wants to see, at a glance, when each recurring report was created, when it last ran and how it has changed.

Those details are part of every entry in `saved_reports.md`, the file of saved report definitions in the report-builder skill of Anthropic's small-business plugin. Entries follow this template:

```
### <Report name>
Created:   <YYYY-MM-DD>
Last run:  <YYYY-MM-DD>
Cadence:   <one-off | weekly | monthly | quarterly>

<the full spec, in the format from report_spec.md>

Revisions:
  <YYYY-MM-DD> — <what changed and why>
```

The `###` heading carries the report's name, and both dates use YYYY-MM-DD. Cadence takes one of four values. Below the full spec, whose format comes from `report_spec.md`, Hollis finds the dated revision lines saying what changed and why.